**Test plan: fixtures for a file-frame handler**

**Test connection** doesn't send a file frame, so an AI security server for Inference hooks (Claude Enterprise only) needs its own fixtures for file checks, which are in beta. A file frame is the request that asks the server to allow or deny one upload. Each fixture below should produce HTTP 200 with a verdict that your policy chose.

**Group 1: `sensitivity_labels.type` is `unreadable`.** The file can hold a Microsoft Purview label, but something in the file prevented the read. Write one fixture per `reason`:

| `reason` | Case it represents |
| --- | --- |
| `encrypted` | An encrypted or rights-protected file, though not all such files give this reason |
| `legacy_binary` | An older binary Office file with no readable label |
| `damaged` | A damaged file |
| `too_large` | Label data or its structure exceeds what the read allows |
| `null` | Nothing else fits |

Add an old-format file with `found`, which is the result when its label is readable.

**Group 2: `type` is `not_checked`.** Anthropic didn't read the labels or didn't finish. Cover `time_limit` (the wait for labels is 1 second), `failed` (failed, skipped or unreliable), `not_supported` (the upload route doesn't read labels) and `null`.

**Group 3: `file.content`.** Include `base64`, where `data` is the whole file in padded base64 per RFC 4648 section 4. Include `not_sent` three times: with `not_supported` for a route that doesn't send content, `not_enabled` for an organization that hasn't turned content on, and `null`.

**Group 4: a replacement.** Pair one file's name with another file's type, size and content. When an upload replaces a stored file, `file_name` is the stored file's name and the rest of `file` describes the new one. No field marks the frame as a replacement.